**Q: Claude desktop Hardware Buddy: which BLE UUIDs, and which direction is which?**

The Hardware Buddy BLE Protocol, spoken by the Claude desktop apps, runs on the Nordic UART Service, the de-facto serial-over-BLE standard. It has one service UUID and two characteristics:

| Role | UUID |
| --- | --- |
| Service | `6e400001-b5a3-f393-e0a9-e50e24dcca9e` |
| RX (desktop → device, write) | `6e400002-b5a3-f393-e0a9-e50e24dcca9e` |
| TX (device → desktop, notify) | `6e400003-b5a3-f393-e0a9-e50e24dcca9e` |

The names are from the device's point of view. The desktop app writes to RX to send data to your device, and your device sends data back to the desktop as notifications on TX.